Edits of a pull request's title or description rarely rerun the pull request review crew (`pr-review-crew` in anthropics/claude-quickstarts). The crew runs again on an edit in just two situations: the base changed, or the current head has not been reviewed yet. An edit also cannot turn a failed crew job green. When the crew's most recent review of that head failed, the run started by the edit fails as well.